**Q: We push MCP servers to everyone through managed configuration, and we also run a strict allowlist. Do I have to list our own servers in `allowedMcpServers` too?**

Mostly no. Claude Code exempts an organization's own servers from the allowlist check in two cases:

- Every entry in `managedMcpServers`, the managed setting that provides remote servers alongside the ones users add.
- Any entry in `managed-mcp.json`, the file that deploys a fixed server set, provided its values use no `${VAR}` expansion outside `env`.

A `managed-mcp.json` entry that uses `${VAR}` somewhere other than `env` falls outside this exemption. Variable references kept inside `env` don't affect it. The exemption concerns the allowlist step only; `managed-mcp.json` servers still go through Claude Code's evaluation before loading, where the denylist check comes first.